**Stream-first, step by step, for Claude Managed Agents**

"Stream-first" names a three-step sequence for starting a turn with the Anthropic Python SDK's beta sessions API. Step one opens the event stream. Step two sends the `user.message` from within the `with` block, while the stream is live. Step three iterates the events.

```python
with client.beta.sessions.events.stream(session_id=session.id) as stream:
    client.beta.sessions.events.send(
        session_id=session.id,
        events=[{"type": "user.message", "content": [{"type": "text", "text": "Review the auth module"}]}],
    )
    for event in stream:
        ...  # process events
```

The order matters since a stream delivers only the events that occur after it opens.